**On-call runbook: alert "fallback credit not applied"**

*Scope.* Fallback credit is a Claude Platform beta. When a model refuses a request, a credit token lets the retry on another model pay that model's cache read price, not its write price, for the tokens that the refused request read from cache. This alert fires when retries are paying write prices.

**1. Confirm the model.** These IDs are listed as supported: `claude-fable-5-2`, `claude-fable-5-1`, `claude-fable-5`, `claude-mythos-5-2`, `claude-mythos-5-1`, `claude-opus-5-6`, `claude-opus-5-5`, `claude-opus-5`, `claude-sonnet-5-6` and `claude-sonnet-5-5`.

**2. Inspect the original request, not the retry.** The refusal includes a token only if the request that was refused carried the beta, `fallback-credit-2026-07-01`. If a deploy dropped that value from first attempts, those refusals have no token, and adding the beta afterward won't produce one.

**3. Measure the delay.** A token lasts 5 minutes. Any retry that leaves later finds it expired and pays the cache write price.

**4. Read the recorded cause.** Best-effort retries succeed at the normal price when their token fails, so they look healthy in success metrics. The field `usage.fallback_credit.status.reason` in the response states why the token failed. If it isn't being logged, add it before closing the alert.

**5. Estimate the damage correctly.**

- Retries that the API rejected were not billed and add nothing to the total.
- Retries that were served at the normal price stay at that price. No credit arrives for them later, so record the extra cost as final.

Fix the cause found in steps 1 to 4, then watch the next batch of retries for a drop in failed tokens.